**Sync now**

**Sync now** fetches the newest version of the GitHub repository files that a Cowork project holds as copies on your computer. Those copies never refresh by themselves. When you or Claude have edited a copy, the edited one remains in the project as a separate file, and **Sync now** places the repository's version next to it. The command belongs to Claude Desktop as deployed by an organization with its own model provider and the GitHub connector, and it doesn't appear in projects if that organization has turned on the project coordinator.